# First-Pass Trademark Clearance and Its Limits

Anthropic's GitHub repository anthropics/claude-for-legal contains an IP Counsel plugin, `ip-legal`, and one of its skills is `clearance`. The skill performs a trademark clearance first pass in two parts. A knockout check looks for problems intrinsic to the proposed mark, and a similar-marks check looks for existing marks that could conflict with it. The product of this work is a flag list, meaning a set of issues raised for a lawyer to review. It is not a clearance opinion, and the skill states that it never concludes a mark is clear.

The distinction rests on what the skill says a real opinion demands. One ingredient is a full professional search covering TESS, state registries, common law sources, international registries, domain and social, and, where relevant, trade dress and design marks. The other is attorney judgment on likelihood of confusion, which depends on factors that a structured triage cannot fully assess.

An empty result must therefore be read narrowly. When the triage reports "no obvious conflicts," it has only failed to find anything, and the mark may still have a problem. The skill warns that clients have been sued over marks that passed a knockout search.

The skill also weighs its two possible errors unequally. Under-calling a conflict is what it terms a one-way door: the logo is on trucks, the product has launched or the TM application is filed, with a problem underneath. Over-calling is a two-way door, because the attorney narrows the list in review. On that reasoning the skill tells Claude to stay on the over-calling side, and it describes its first-pass disclaimer as the loudest guardrail in the plugin.